# Five mistaken beliefs about server-side fallback

Server-side fallback is a beta (`server-side-fallback-2026-07-01`) on the Claude API and on Claude Models on Google Cloud (Anthropic managed). A request that sets `fallbacks` is retried on another model after a refusal. Sticky routing then sends later requests for the conversation straight to the model that answered.

**"Once a conversation switches models, it stays switched."** Sticky routing holds for about 1 hour after the latest request it served, and it is best effort. The requested model can run again at any time, so code must accept an answer from either model.

**"Sticky routing keeps a copy of the conversation."** The stored record is a hash of the conversation's start plus the model's ID, without the content. Under zero data retention (ZDR) or with customer-managed encryption keys, nothing is recorded, and those requests therefore have no sticky routing.

**"Errors from a fallback model are always hidden."** Its 429 or 529 isn't returned. A server error that happens once its attempt is under way does reach the caller, as it would on a direct request.

**"Every model in the list gets a try."** On a message thread, the API might skip a fallback model.

**"Each fallback turn has to be cleaned up before it is replayed."** Edits matter only when the refusal came partway through a stream, because only then do blocks precede the last `fallback` block, the marker of the handover. Even then, `text` blocks stay, and so does everything after that marker. Requests that enable Resumable Messages follow different rules for which blocks remain in `content`.